The set of tools in a Claude API request counts toward grammar cache invalidation when that request uses structured outputs and tool use together. Structured outputs compile a JSON schema into a grammar and cache it for faster reuse. In a request that also uses tools, changing which tools are included invalidates that cache, just as a structural schema change does. The behavior applies to Claude Mythos Preview and to every model with a version number of 5.5 or lower, Claude Fable 5.2 included.